Anthropic's product-management plugin uses `~~meeting transcription` as the placeholder for whatever meeting transcription tool the user connects. It includes a Fireflies MCP server for this category. Gong, Dovetail and Otter.ai are listed as other options in the plugin's CONNECTORS.md, which sits in the anthropics/knowledge-work-plugins repository on GitHub.